Farid, an account manager, gets good results when he asks Claude in a private Slack chat to use a tool linked to his own claude.ai account. In the shared sales channel he expects the same tool to be there automatically, and it isn't. He starts copying results over from the DM by hand.

Claude Tag treats the two places differently. A session in a channel works with the connections that an admin attached to that channel, while a one-to-one DM runs on Farid's own account.

He doesn't have to keep copying. Claude can also use a member's personal connectors, listed at `claude.ai/customize/connectors/yours`, in a channel. Two conditions apply: it is for that member's own tasks, and it happens only after the member allows it.